# Design note: naming Claude deployments for Claude Code on Microsoft Foundry

**Background.** A deployment is the named instance of a Claude model that you create in a Microsoft Foundry resource. Claude Code works out which model it is talking to by reading the deployment name in model variables such as `ANTHROPIC_DEFAULT_OPUS_MODEL`, so the name carries information.

**Option A: use the model ID.** A deployment called `claude-opus-4-8` identifies itself as Opus 4.8 and needs no extra configuration.

**Option B: use a custom name and map it.** Teams with their own naming convention can add `modelOverrides` to `settings.json`. The key is the model ID and the value is the deployment name:

```json
{
  "modelOverrides": {
    "claude-opus-4-8": "team-opus-prod"
  }
}
```

With this entry Claude Code knows that `team-opus-prod` serves Opus 4.8.

**What happens with neither option.** A name that Claude Code cannot match leaves it assuming a context window size. Its default assumption is 1M tokens, so a deployed model that accepts less needs its real window set. Before v2.1.323 the assumption was 200K, and users of those versions append `[1m]` to the name in the model variable when the model accepts 1M.

**Version setting.** Whichever naming option you take, choose a specific model version while creating the Azure deployment. Do not select "auto-update to latest."

**Checking the connection.** After configuration, `/status` inside Claude Code confirms the provider. Its API provider line reads `Microsoft Foundry` and includes the resource name or base URL that you configured.